# After the error: what state is the workspace in?

When an Admin API request for customer-owned storage fails, find out what was saved before fixing anything. Customer-owned storage is the Enterprise Frontier Safeguards (EFS, beta) feature that holds Sealed Safety Data in your own bucket, and the code to inspect is `error.details.error_code`.

**Attach requests.** Unless the `message` lists changes that were saved, an attach that fails with any of these codes changes nothing:

| Code | Cause | Next move |
| --- | --- | --- |
| `storage_not_attachable` | The bucket isn't activated, or `external_storage_id` names no External Storage (Anthropic's record of a bucket) in your organization | Activate the bucket or fix the ID, then resend. If the `message` cites another reason, contact your Anthropic account team. |
| `storage_profile_mismatch` | Bucket and workspace must have the same user profile, or both have none | Follow the `message` |
| `approval_required` | Anthropic hasn't approved your organization to turn off Anthropic Human Review | The approval is what's missing |
| `workspace_policy_violation` | Your organization's policy refuses the request, for example by requiring Anthropic Human Review | The policy is the obstacle |

**Requests that set both storage fields.** `inference_data_privacy.safeguards_storage` and `inference_data_privacy.transcripts_storage` can be set together. Anthropic stops the entire request when a check on either one fails, so a valid value in one field doesn't rescue the other.

**Create Workspace requests with a bucket attached.** Here the state to check is whether the workspace exists. `approval_required` and `authorization_check_unavailable` both mean that it wasn't created. The second calls for a resend once the seconds in the `Retry-After` header have passed. `workspace_created_incomplete` means the opposite: the workspace is there, so don't repeat the request.